Reading both members and groups in a Claude Enterprise (claude.ai) organization normally involves two scopes on the Enterprise Admin API key: `read:members` for members and invites, and `read:rbac_groups` for groups. One read-only scope can stand in for both across the Claude Admin API's user management `GET` endpoints. It reaches members, invites, groups, group members and custom roles, and it is named `read:org_audit`.